Create a version does not need to be sent again when its check finds your upload in the Claude Platform Plugins API. After a failed request, you list the plugin's versions and examine those newer than the `latest_version_id` recorded beforehand. If one of them is yours, with a `created_by` that is an `api_actor` carrying your key's `api_key_id`, go on with that version. Where several runs share the key, its `release_notes` must also match what you uploaded.